**"Outcome unknown" tool calls in Claude Code**

Outcome unknown is the marking placed on an interrupted tool call that is shown to Claude after its session changes runners. Making that interrupted call visible to Claude was an improvement in Claude Code 2.1.309. It applies to self-hosted runner sessions that move to a new runner.